An analyst at a survey firm submitted 5,000 free-text answers to Claude in one go and now cannot find where the output lands. He has been searching the submission response for the text.

He created a Message Batch on the Claude API with `POST /v1/messages/batches`. The batch object has a `results_url` field, which points to a `.jsonl` file with the results. In the example response its form is `https://api.anthropic.com/v1/messages/batches/{batch id}/results`:

```json
"results_url": "https://api.anthropic.com/v1/messages/batches/msgbatch_013Zva2CMHLNnXjNJJKqJ2EF/results"
```

The field is a string or null and is specified only once processing ends, which can take up to 24 hours. Results in the file are not guaranteed to follow request order, so he matches each one to its survey answer by the `custom_id` he assigned.